If Anthropic suspends Program Model access, for example to address suspected misuse, a constrained product at Specialized Access should still be available to its Approved End Customers. The organization running it under the Cyber Verification Program therefore needs a fallback, such as switching to a Claude model outside the set of Program Models. This obligation is called resilience in the Anthropic Cyber Defender Program Requirements (version 1.0, effective November 16, 2026), whose access tier summary lists the fallback among the Specialized Access items for Constrained Offerings.